Managed Agents and the Messages API differ in their support for token counting, the Claude Platform feature that estimates a message's input tokens before it is sent. The status for Managed Agents is Not available, so an application built on Managed Agents cannot count tokens there. The status for the Messages API is Available, with all models on six platforms including the Claude API, and with four models on Amazon Bedrock (bedrock-runtime).